**Q: Finance rejected any extra spend, so fast mode is off the table. Are we stuck with how long our Claude API replies take to generate?**

No. Fast mode (the `speed` field on a request) pays for faster output, but you can shorten the same wait by having the model write fewer output tokens, and that adds no cost. Two changes do this. One is specifying an output shape, so the reply stops narrating its way to the answer. The other is a lower effort level; effort sets how many tokens the model spends on thinking, text and tool calls. Both carry risk: a shape can cut content the task needs, and lower effort gives up some capability. Check them on your eval, your scored test tasks, just as carefully as you would check fast mode.